Match recaps for an amateur football league are generated by Claude from a PHP service that just changed providers. The developer updated the main model name, then noticed a second one, a constant that feeds the backup model for declined requests.

That constant needs the same review. `RefusalFallbackMiddleware` is the Anthropic PHP SDK class that retries refused `->beta->messages` calls on providers without server-side fallback support, and the model handed to it must use the ID of the provider that the client talks to. The fallback model is `claude-opus-4-8`, spelled the way that provider spells it:

```php
requestOptions: ['middleware' => [
    new RefusalFallbackMiddleware([['model' => $providerFallbackModelId]]),
]]
```

IDs do vary: Amazon Bedrock adds an `anthropic.` prefix, as in `anthropic.claude-opus-5-5`. Bedrock's `MantleClient` and Microsoft Foundry's `Foundry\Client` can't rely on the middleware, though, and the retry is written by hand on both.